The OS login name reaches the OpenTelemetry collector whenever Claude Desktop on 3P (third-party deployments) exports telemetry, because the attribute carrying it is always sent. An administrator who wants a different value there sets one in the managed-configuration key `otlpResourceAttributes` ("Resource attributes", available from version 1.5354.0), which replaces the login name. The attribute to set in that object is `process.owner`.